**Q: My Zoom token response came back with an `api_url` field pointing at an EU host. A colleague says I can keep calling the normal global address and it will still work. Is he right?**

He is. The Zoom Plugin's API Architecture reference states that the global URL `https://api.zoom.us` always works regardless of the user's region, and that regional URLs exist for compliance and are not required. The `api_url` field in the Zoom OAuth token response indicates the user's data region:

```json
{
  "access_token": "eyJ...",
  "api_url": "https://api-eu.zoom.us"
}
```

Its intended use is data residency compliance. To route requests regionally, append `/v2/` to that value, which turns `https://api-eu.zoom.us` into the regional base URL for Zoom REST API calls.